**Is it true that Legora's CEO singled out Claude's intelligence as the thing that made it stand out?**

Yes. Max Junestrand, CEO of the legal technology company Legora, said in Anthropic's customer story: "Claude's exceptional intelligence is what truly sets it apart for us." He also named two practical strengths, saying Legora had found Claude "brilliant at instruction following, and at building agents and agentic workflows." These are Junestrand's own assessments of Claude. They match what Legora prioritized when it evaluated AI models, which was intelligence together with adaptability for complex legal workflows and changing client needs.